A language-tutoring app wants to try a friendlier system prompt. The developer's plan is to clone the tutor's configuration under a new name and keep a spreadsheet that records which copy produced which lessons.

Claude Managed Agents already tracks this history. An agent is a persisted, versioned configuration, and its config is changed with `POST /v1/agents/{id}`. An update that changes the agent creates a new immutable version under the same ID. (An agent managed with `ant apply` is changed by editing its file and re-running that command.)

Sessions, the individual runs, pin to a version at creation. Lessons already running keep their version. To reproduce a lesson on an older prompt, the developer passes `agent` to `POST /v1/sessions` as `{type: "agent", id, version}`. Passing only the ID string selects the latest version.